An in-house lawyer at a kitchenware company usually sends polite letters to copycats, but one dispute calls for a tougher line, and she wants to know which tone the draft will take. In send mode, the `/ip-legal:cease-desist` skill in Anthropic's claude-for-legal repository calibrates a cease-and-desist letter to the team's enforcement posture. It reads `Default posture:` under `## Enforcement posture` in the practice profile, the plugin's `CLAUDE.md` file written by its cold-start interview. The value is aggressive, measured or conservative, and it shapes the letter's firmness, deadline and consequence language.

For her one dispute, she can record a posture override in that matter's `matter.md`, which the skill loads when matter workspaces are enabled. Matter-level overrides in `matter.md` beat the practice default. She then starts the draft:

```
/ip-legal:cease-desist --send
```